A data analyst at a media startup has been asked to chart when the roles in the company's Anthropic organization were added and when each one last changed. His script has to parse the dates, and he wants to know the format before writing it.

The roles come from the `anthropic_rbac_roles` data source in the Anthropic Terraform provider, currently in public beta. Each RBAC (role-based access control) Role in its `items` list carries two read-only time attributes. `created_at` indicates when the role was created, and `updated_at` indicates when it was last updated.

Both have the type String and hold RFC 3339 datetime strings, a standard text format for a date and time. His script should read the values as text and parse them as RFC 3339, using `created_at` for the addition dates and `updated_at` for the most recent change.